Handling environment variables and tokens carefully does not cover every credential that a local Model Context Protocol (MCP) server could pick up, because files count too. Secrets also sit in directories on disk, with `~/.ssh` and `~/.aws` as typical cases, and an unconfined server can read anything your account can. The control that really puts those directories beyond an MCP server's reach is process isolation.